**The Claude for Google Drive app covers live editing**

Claude for Google Drive is the app that a Google Workspace admin approves so that an organization's users can connect Claude, and live editing of Google Docs, Sheets, and Slides uses that same app. Admins approve it once. No separate approval is needed for Docs, for Sheets, or for Slides.